Two services at a museum audio-guide company share one request template for the Claude API. The script-writing service runs fine. The new fact-checking service, which points at another Claude model, fails on every call with a 400 `invalid_request_error`:

```text
"thinking.type.enabled" is not supported for this model. Use "thinking.type.adaptive" and "output_config.effort" to control thinking behavior.
```

The shared template turns on extended thinking, the deprecated setting that gives Claude a fixed budget through `budget_tokens`. This message means that the model being called has no extended thinking, so adjusting the budget number won't help. Extended thinking is supported on `claude-mythos-preview`, `claude-haiku-4-5-20251001`, `claude-opus-4-6`, `claude-sonnet-4-6` and `claude-opus-4-5-20251101`.

The fix is to migrate the fact-checker's request. It moves from the fixed budget to adaptive thinking, with `thinking.type` set to `adaptive`, and controls thinking behavior through `output_config.effort`.